An amateur-astronomy app stacks hundreds of telescope frames into one image. Its developer wants to report early that stacking has begun, then deliver either the finished picture or a failure, and needs to know which kind of reply leaves room for another.

With async tools on the Claude Messages API (Claude Opus 4.8 and newer models, no beta header), the `status` field of a `tool_result` block settles it:

| `status` | State of the call |
| --- | --- |
| `running` | Open, and accepts more results |
| `completed` | Ended |
| `failed` | Ended with an error |

So the first reply uses `running`, which also requires the `wait_20261101` wait tool in `tools`. The finished image report uses `completed`, and corrupt frames get `failed` with non-empty text content. After either of those two, the call is over. In batch processing, a `tool_result` block can't carry `status` at all.